**Worked Example: Categorizing a Product Catalog with Autosheet**

Suppose an online shop keeps 5,000 products in a Google Sheet, one per row, and wants each product assigned to a category. This matches one of the bulk uses listed for Autosheet, the Claude marketplace plugin that lets Claude run a specialized spreadsheet agent directly in Google Sheets: enriching and categorizing product catalogs for e-commerce and merchandising.

**The request.** The merchandiser gives Claude the sheet's URL (its ID would also work) and an ordinary-language prompt such as: "Assign a category to every product in this catalog."

**The run.** Autosheet launches an agent on the catalog. The agent inspects the spreadsheet, plans its steps, carries them out and returns a report of the result.

**The time estimate.** The Autosheet listing states that row-by-row bulk processing with AI runs at up to 1,000 rows per minute. At that top rate, 5,000 rows divided by 1,000 rows per minute gives five minutes. Because the rate is a maximum, five minutes is the best case for this catalog.

**Related requests.** The same row-by-row approach covers other work that the shop might have. It could translate or rewrite product descriptions, since Autosheet generates, rewrites and translates content at scale for SEO and localization. It could clean, standardize and deduplicate messy records, or classify a large dataset. A sales team could have leads enriched and scored for outbound work through bulk web search.